A memory can be attached to its memory store by referencing the store resource's `id` in HCL instead of typing the ID as a literal. The Anthropic Terraform provider's documented example does this while saving a sample formatting preference at `/preferences/formatting.md`, with each argument on its own line:

```terraform
resource "anthropic_beta_bedrock_memory" "example_beta_bedrock_memory" {
  memory_store_id = anthropic_beta_bedrock_memory_store.example_beta_bedrock_memory_store.id
  content         = "Prefers short answers, with dates in ISO 8601 format."
  path            = "/preferences/formatting.md"
}
```

The resource type that holds the text is `anthropic_beta_bedrock_memory`.